Claude Fable 5.2 ran at `high` effort, its default on the Messages API, in Anthropic's repository-task measurement of output caps (limits on tokens per turn). With a 16,384-token cap it solved about 20% of tasks, the average of two runs at 19.5% and 21.1%. It solved 77.4% at 64,000 tokens and 78.2% at 128,000, each from a single run. A turn that reached the cap ended its attempt.